**Q: I want to add a simple download endpoint to the assistant-ui × Claude Managed Agents quickstart that takes just a file ID. That's consistent with how the project does things, isn't it?**

It isn't. The quickstart's CLAUDE.md (in `managed-agents/assistant-ui` of anthropics/claude-quickstarts) says directly: "Don't add a session-less file route." File access is tied to a Managed Agents session. Every route under `app/api/sessions/[id]/` must pass the session id through `ownedSession()`, defined in `lib/owned-session.ts`, before it touches the API. File downloads carry an additional check that the requested file belongs to that session. A download route therefore has to work with a session id and perform both checks.